# The standard request headers in MCP Streamable HTTP

In the Streamable HTTP transport of the Model Context Protocol (MCP), revision 2026-07-28, a client sends each JSON-RPC message as its own POST and copies selected body fields into HTTP headers. Load balancers, gateways and observability tools can then route or inspect a request without parsing its JSON. Two such headers are REQUIRED for compliance.

`Mcp-Method` repeats the body's `method` field and appears on all requests. `Mcp-Name` is needed for three methods, `tools/call`, `resources/read` and `prompts/get`, and it takes its value from `params.name` or `params.uri`.

A call to a tool named `get_weather` shows both headers in place:

```http
POST /mcp HTTP/1.1
Host: example.com
Content-Type: application/json
Accept: application/json, text/event-stream
MCP-Protocol-Version: 2026-07-28
Mcp-Method: tools/call
Mcp-Name: get_weather

{
  "jsonrpc": "2.0",
  "id": 1,
  "method": "tools/call",
  "params": {
    "name": "get_weather",
    "arguments": {
      "location": "Seattle, WA"
    },
    "_meta": {
      "io.modelcontextprotocol/protocolVersion": "2026-07-28",
      "io.modelcontextprotocol/clientInfo": {
        "name": "ExampleClient",
        "version": "1.0.0"
      },
      "io.modelcontextprotocol/clientCapabilities": {}
    }
  }
}
```

Inside `params`, the tool's `name` and `arguments` sit beside a `_meta` object that carries the protocol version, the client's name and version, and the client's capabilities.

Reading a resource works slightly differently, because the target is identified by a URI. For `resources/read`, `Mcp-Name` holds the value of `params.uri`, so a read of a configuration file sends `Mcp-Method: resources/read` together with `Mcp-Name: file:///projects/myapp/config.json`.

Some names and URIs cannot be safely written as a plain ASCII header value, for example when they contain non-ASCII characters. The client MUST then encode the value in the Base64 sentinel format, `Mcp-Name: =?base64?{Base64EncodedValue}?=`.